A person who wants Claude to add an alarm to their iPhone, change it or remove it is served by one skill in the Superclock plugin. The same skill handles timers, which it can start and stop, and limits on time spent in apps. Viewing changes, undoing them and sending feedback fall under it too. Its name in the Claude marketplace listing is `superclock-alarms`.